Reading documentation and guidelines is the job of four tools in a Claude plugin for exploring and debugging observability data. Three have "docs" in their names: `read_dataprime_intro_docs_v1`, `read_rum_log_intro_docs_v1` and `read_rum_sdk_docs_v1`. The fourth, `read_metrics_guidelines_v1`, has "guidelines" instead. The plugin that carries them is Coralogix, listed in the Claude marketplace.